A sales manager asks Rashid why the briefing from three weeks ago looked different from today's. Rashid, who works in sales operations, has edited his instructions to Claude many times since then and cannot reconstruct which wording was in use that day.

Adam Ward, a field marketer at Anthropic who built a weekly sales digest with Claude Code, recommends versioning the prompt document, meaning the written instructions Claude works from. His method is to instruct Claude to save each update as a numbered version with a one-line note of what changed. The purpose, he says, is to have a record of the prompts that produced each past run.

Rashid gives Claude that instruction. From then on, each edit gets its own number and a short note, and a question about an older briefing can be checked against the version behind it.